**Reviewing a GitHub Actions federation rule before it is created**

A reviewer reading a Claude Admin API federation rule for GitHub Actions should flag two mistakes and confirm one repository setting. Matching on `subject_prefix` is a mistake, given that GitHub formats `sub` in more than one way. Omitting the event type is another, because people outside the project can start certain other events on main. The setting to confirm is that main is protected, since any job triggered by a push there qualifies. A sound rule matches the claims `repository_id`, `repository_owner_id`, `ref` and `event_name`.

```python
claims = {
    "repository_id": "<repo-id>",
    "repository_owner_id": "<owner-id>",
    "ref": "refs/heads/main",
    "event_name": "push",
}  # goes in match["claims"] of federation.rules.create
```